# Commit message, explained: swapping the Python client for Claude Platform on AWS

A developer moving a Python tool off Amazon Bedrock committed: "Replace Bedrock client with AnthropicAWS; print both request IDs." Here is what that commit covers.

**The dependency.** `anthropic[bedrock]` was removed and `anthropic[aws]` was added. The new client class is `AnthropicAWS`, which is in beta. It takes the place of `AnthropicBedrockMantle` in code written for `bedrock-mantle`, and of `AnthropicBedrock` or the Bedrock SDK in code written for `bedrock-runtime`.

**The call.** The commit sends one message to Claude Opus 5.6 through `with_raw_response`, which exposes the response headers:

```python
from anthropic import AnthropicAWS

client = AnthropicAWS()

response = client.messages.with_raw_response.create(
    model="claude-opus-5-6",
    max_tokens=1024,
    messages=[{"role": "user", "content": "Hello!"}],
)

print(response.headers.get("x-amzn-requestid"))  # AWS request ID
print(response.headers.get("request-id"))  # Anthropic request ID

message = response.parse()
print(message.content)
```

`response.parse()` turns the raw response into the message, whose `content` holds the reply.

**Why two IDs.** `x-amzn-requestid` is the primary identifier. CloudTrail indexes it, and it serves investigations in AWS tooling and cases with AWS support. `request-id` is secondary and belongs in messages to Anthropic support.

**What the commit title understates.** The client swap is one item on a longer list. A move from Bedrock to Claude Platform on AWS also changes the signing context, base URL, API format, model IDs, streaming format, request headers and region availability, and the platform provisions a new Anthropic organization. SigV4 request signing is still supported.